A middle-school teacher, Mr. Okafor, runs a game club after class and also tutors students who are at very different levels in math. He wants evidence that ordinary builders have made either kind of thing with Claude before he invests an afternoon.

Anthropic's July 25, 2025 article on Claude-powered artifacts, apps built in the Claude app that interact with Claude through an API, lists what early users had already made. Two entries match his interests. One is AI-powered games with NPCs (non-player characters) that remember conversations and adapt to player choices. The other is learning tools that adjust to individual skill levels and provide personalized tutoring.

To try either, he would enable the interactive capability in the Claude app, describe the game or tutor, and let Claude write the code.